**Review comments on a deployment plan for an agent that uses Claude's memory tool**

A team drafted a plan for a multisession coding agent. The agent uses the memory tool, through which Claude stores progress notes in files under `/memories` that the team's application reads and writes on Claude's behalf. The reviewer corrected four statements.

**Draft:** "On AWS we must use Claude Platform on AWS, since Bedrock lacks the memory tool."

**Comment:** Bedrock has it. Amazon Bedrock and Amazon Bedrock (bedrock-runtime) both support the tool, alongside Claude Platform on AWS. That makes three AWS routes, each with all models.

**Draft:** "Our Google Cloud fallback only gets memory on the Anthropic managed offering."

**Comment:** The Google managed offering of Claude Models on Google Cloud supports it as well. The two offerings have the same entry: Available, for all models.

**Draft:** "We need to integrate a separate memory API."

**Comment:** The memory tool is used through the Messages API, and the applicable endpoint is `/v1/messages` with the `memory` tool. What the team must build is the handler that runs each requested operation and answers with a `tool_result` block. A failed operation is reported by setting `is_error` to `true`:

```json
{
  "type": "tool_result",
  "tool_use_id": "toolu_01C4D5E6F7G8H9I0J1K2L3M4",
  "content": "Error: The path /memories/notes.txt does not exist",
  "is_error": true
}
```

**Draft:** "The tool is eligible for zero data retention on any model without conditions."

**Comment:** Add the condition. The memory tool is eligible for zero data retention (ZDR), but restrictions apply to Covered Models. Being usable on every model does not remove that qualification.